Keep the value after the `?` and delete the earlier one when a database URL names two different users, passwords, hosts, ports, or databases. That part of the URL is called the query, and a self-hosted Claude Managed Agents server doesn't start after an upgrade while it contradicts the rest of the string. Count the ports as well: with four hosts, the string needs either one port or four. Both checks apply regardless of the release you are upgrading from.